Five developers share a mobile game codebase, and each has been telling the assistant a slightly different story about how to build and test it. Their lead, Kwame, wants one agreed version that travels with the repository.

Project instructions in Claude Code do that job. They are a CLAUDE.md file, markdown that Claude reads at the start of every session, stored in either location:

```
./CLAUDE.md
./.claude/CLAUDE.md
```

Team members receive the file through version control. Because everyone gets it, the content should apply to anyone working on the project: build and test commands, coding standards, architectural decisions, naming conventions and common workflows. Kwame keeps personal preferences out of it, since the file is meant for project-level standards, and commits it alongside the code.